A Statement of Compliance comes first, then a Protocol Summary with Synopsis, Schema and Schedule of Activities, and third an Introduction covering Rationale, Background and Risk/Benefit. Objectives and Endpoints is number 4, Study Design is number 5, and Study Population, with Inclusion/Exclusion Criteria, is number 6. This numbering of the six foundation sections is the one shown in the example completion summary of Step 2, Protocol Foundation, in the clinical-trial-protocol skill of the anthropics/healthcare repository.